Before trying account creation for a moving-company quote tool, the developer has to pick a Claude login. His work account is on the company's Enterprise plan, and he also keeps a personal account on the Free plan.

The personal account is the better choice. He is testing sign-up from your connector, the Signing in with Claude beta feature in which Claude offers **Continue with Claude** to people who add a connector. On a Team or Enterprise plan, the test might be blocked, or it might add the connector for the whole organization, colleagues included. Where possible, the test should run on a Free, Pro, Max or Ultra plan, with an account that can add connectors. To use it, he selects **Copy test link** from the connector row's menu in the Claude Console and opens the link as the personal account.